# Questions about the stages of a Linked billing app

Linked billing is a beta feature of Claude Platform OAuth in which customers link their organizations to your app and you bill requests to them. These answers follow an app from testing to deletion.

**A tester set a $50 USD limit before launch. What happens to it once the app is live?**
It stays. The monthly spend limit on the approval page is the customer's spend cap, the ceiling on what you can bill them each month. After launch the customer can raise or remove it.

**Can a customer of a live app link with no cap?**
Yes. The cap is optional, the amount field begins empty, and **Continue without a limit** is offered. A cap has no practical maximum, and it can be removed in the Claude Console.

**Who on the customer's side do the cap rules apply to?**
They apply to the person who links, and to the customer's Admin and Billing members in the Console.

**Anthropic rejected a change to my live app. Is it rolled back?**
No. The change remains in effect, and only test users can make new connections. You can't republish, and further edits don't open a review, so ask Anthropic support for another one.

**Where do I delete the app?**
On its **Settings** tab, save or discard pending changes, then click **Delete app** under **Danger zone** and confirm with **Delete app**. You can also choose **Delete** from the app's row menu on the OAuth apps page. Deleting can't be reversed and unlinks all customers, so notify them beforehand.